**Q: Our codebase is futures all the way down, and I'd like Claude's async streams to fit that style. Can I keep a short lambda for chunks and still find out whether the stream succeeded?**

Yes. After `subscribe()`, the Anthropic Java SDK lets you chain `onCompleteFuture()` and then `whenComplete()`. This is the future-based alternative to writing an `AsyncStreamResponse.Handler`, the class with `onNext` and `onComplete` methods. In the callback, a non-null `error` means the stream failed, and `null` means there are simply no more chunks.

```java
client.async().messages().createStreaming(params)
    .subscribe(chunk -> IO.println(chunk))
    .onCompleteFuture()
    .whenComplete((unused, error) -> {
        if (error != null) {
            throw new RuntimeException(error);
        } else {
            IO.println("All chunks received");
        }
    });
```

`params` holds your `MessageCreateParams`. On JDKs older than 25, replace `IO.println` with `System.out.println`.